Session metadata is one of the two kinds of data in a Compliance API session record for Claude Cowork or Claude Code, alongside session content. It consists of the verified user ID and email address, the organization ID, the session ID and per-message IDs, and timestamps. Anthropic listed these items when it announced the coverage on August 11, 2026.